The internal portal of a music streaming service caches what it last wrote about Claude's participation in each Slack channel and shows that as the current state. A playlist editor points out that the portal says "only when mentioned" while Claude is plainly replying unprompted.

The cache assumes that the Claude Tag API (beta, available to Claude Enterprise organizations only) is the sole writer of `reply_mode`. It isn't. A mode that a person chooses in Slack or in claude.ai replaces the stored one, and that remains true even in Claude Tag read-only mode. Someone can select **Respond automatically**, and the portal's `{"type": "mention_only"}` is replaced by `{"type": "automatic"}`.

The portal should read the channel with a `GET` request when it displays the value. If the team wants its own choice back, it stores the mode again with Update Slack Channel, knowing that a person can change it once more.